Files ending in `.cs` have a matching language server plugin for Claude Code in Anthropic's claude-plugins-official repository. Someone working on a C# project who wants code intelligence and diagnostics for those files can use the plugin whose list of supported extensions consists of `.cs` alone. That plugin is csharp-lsp, found in the repository's `/plugins` folder.